The solver heuristics file of Anthropic's math-olympiad plugin, `solver_heuristics.md`, treats geometry separately from other olympiad problems. It holds that the standard moves of induction, invariants and extremal choices are often wrong-shaped for olympiad geometry. In their place it recommends six tools: coordinate bash (placing the figure in coordinates and grinding out the algebra), auxiliary points, power of a point, spiral similarity or rotation, inversion, and angle chasing.